**Dropping old page fetches without a recap**

After crawling two hundred product pages, a site-audit agent for online shops still carries every page's raw output in its Claude API conversation. The broken links were logged long ago. The developer considers writing a step that condenses those outputs into a recap, although nobody needs one.

Context editing suits this case because it removes content and summarizes nothing. Tool results (what each tool call returned) and thinking blocks (Claude's completed reasoning) are cleared from the transcript according to thresholds that the developer configures. The audit continues with a lean transcript.

Its scope is a single session. It will not carry today's findings into next month's audit, which is the job of memory, where Claude keeps files in a memory directory. If the conversation still nears the context window limit, compaction is the pattern that summarizes earlier context.